**Where in the environment config do I set network policy and hardening options for a self-hosted sandbox? I only see `type`.**

Nowhere, because this is the whole config for a self-hosted Claude Managed Agents environment (Python):

```python
environment = client.beta.environments.create(
    name="self-hosted", config={"type": "self_hosted"}
)
```

Container lifecycle, hardening and networking belong to you here, whereas Anthropic handles them for `cloud`. Run the container as non-root, make the root filesystem read-only and drop capabilities. The sandbox can reach whatever your VPC or firewall permits.

Two tools fall outside those rules. `web_search` and `web_fetch` execute on Anthropic's servers in both environment types, so your firewall doesn't govern them. Turn them off in the agent toolset, or restrict each one with `allowed_domains` / `blocked_domains`.